**Recaps for Bedrock, Vertex, Foundry, and telemetry-off users**

Claude Code users on Bedrock, Vertex, or Foundry, along with those who had set `DISABLE_TELEMETRY`, began getting context on returning to a session as of April 15, 2026. Version 2.1.110 switched this on for them under the name session recap. Anyone who preferred not to have it had two exits: setting `CLAUDE_CODE_ENABLE_AWAY_SUMMARY=0` in the environment, or turning it off in `/config`.